**Getting the table into a spreadsheet**

Noreen, an organization owner who also handles finance for a municipal utility, has been copying rows of per-member Claude usage off the screen and pasting them into her cost workbook. With hundreds of members, it takes most of an afternoon.

The **Breakdown** tab (beta) of the **Analytics** page in the Claude government organization admin portal can save its table as a file. Noreen opens **Usage > Analytics**, selects **Breakdown**, sets a range of up to 31 days with **First day** and **Last day**, sets **Group by**, **Each row covers**, and **Sort by**, and clicks **Apply**. Then she clicks **Download CSV**, which saves the table, up to 50,000 rows.

This button is separate from the **Download** menu found outside the **Breakdown** tab, whose top users file lists at most 100 users.